"How are you different from them?" is a question a salesperson can prepare for when a prospect is weighing a competitor. A good answer reflects how the rival presents itself today, points to real advantages on what this buyer values, and draws the contrast without attacks. To get that head-to-head guidance, the rep names the competitor and asks Claude to search the web for its positioning and messaging, then produce a comparison document with suggested wording.